**Is HIPAA eligibility in Claude Managed Agents decided feature by feature? I'm wondering whether self-hosted workers are rated differently from the rest.**

It's one status for the whole product: Claude Managed Agents is not eligible for HIPAA. That holds across all Managed Agents sub-features, and self-hosted workers, the beta processes that run session tool calls on infrastructure you operate, are among them. Hosting the sandbox yourself therefore doesn't alter the HIPAA answer. Take care not to carry over the rule for zero data retention (ZDR), which is worded differently. ZDR is also marked not eligible, yet it has an exception for self-hosted Managed Agents under Legacy ZDR, whereas the HIPAA status comes with no exception.